"How Claude's text watermark works" is an Anthropic post giving the background on Anthropic's text watermark, the mark carried by text that supported Claude models generate. It is at https://www.anthropic.com/news/claude-text-watermark. For coverage, the page to read is the support article "How Claude marks AI-generated content," which names the models and platforms that the watermark covers and is at https://support.claude.com/en/articles/16266773-how-claude-marks-ai-generated-content.